**How much weight one run of a Claude API latency test carries**

Someone reading that a change made a Claude API application faster needs to know how much evidence supports the claim. A single run only indicates an effect, and it should be described that way. For this reason the number of tasks and the number of runs belong in every before-and-after report, next to the figures for the old and new setups.